**`search_result_index`**

`search_result_index` is a field of the `search_result_location` citation type in the Claude Messages API. It is the 0-based index of the cited search result among all `search_result` content blocks in the request, taken in the order they appear across messages and tool results. The count is separate from `document_index`, the index used by document citations. Server-side web search results are not included in it.